**How do I stop schema retrieval from surfacing abandoned tables?**

*Our warehouse keeps growing, and the lookup that feeds table info to Claude pulls in old tables nobody touches. Any ideas?*

Usage data can steer the lookup. For RAG (retrieval augmented generation), where a search selects the schema details that go into Claude's prompt, the Claude Cookbook guide "Text to SQL with Claude" (September 23, 2024) suggests two refinements as databases grow. A **recent usage filter** includes only the tables that have been queried a certain number of times in a set timeframe, which keeps the focus on actively maintained, fresh data. **Query frequency ranking** orders the RAG results by how often each table is queried in production, which prioritizes commonly used data. The guide offers both as directions to explore, and it leaves the query count and the timeframe for you to choose.